**Q: I thought Check Point's Claude integration was only usage counts. Does it look at what's inside chats and files?**

It does both. Check Point's Workforce AI Security integration with the Claude Compliance API gives enterprises audit-grade visibility into Claude usage across surfaces and organization-level MCP (Model Context Protocol) servers, including per-user and per-surface usage analytics. Beyond those analytics, it performs content-level exposure analysis across chats and uploaded files. That analysis flags PII (personally identifiable information), credentials, and regulated data for your existing security workflows. The Compliance API is how security platforms monitor Claude activity. It provides conversation content such as chats, uploaded files, and projects for Claude Enterprise, and conversation content is not available through it for Claude Platform. Check Point publishes a setup guide for the integration.